**I'm new to this. My Claude API cost report shows daily totals, but I'd like to see where the money goes. Can I split it up?**

You can, with the optional `group_by[]` query parameter of the legacy `GET /v1/organizations/cost_report` endpoint. It has two options, `"description"` and `"workspace_id"`, and you may pass any subset of them: one, the other or both.

```bash
curl -G https://api.anthropic.com/v1/organizations/cost_report \
    -H 'anthropic-version: 2026-10-21' \
    -H "Authorization: Bearer $ANTHROPIC_API_KEY" \
    -d 'starting_at=2025-08-01T00:00:00Z' \
    -d 'group_by[]=description' \
    -d 'group_by[]=workspace_id'
```

Once you group, a time bucket's `results` list, which holds that day's cost items, may contain several entries. Write your parsing code to loop over the whole list.